Recovery takes two steps when async tools are refused during a Claude Managed Agents (beta) session. Interrupt the agent, which ends its open scripts, and then create a new session. The new session should have no async tools, unless the thread's model was the cause, in which case a supported model is also an option. This refusal by the Messages API, whether for the model or the organization, reaches the stream as `model_request_failed_error`, a type not unique to async tools.